A backend engineer who dislikes lifting his hands to the arrow keys notices indicators at the bottom of Claude Code for tasks, teams, diff and artifacts. He wants to move among them, open one and get back to typing.

The `Footer` keybinding context governs footer indicator navigation. Horizontal movement uses `footer:next` (Right) and `footer:previous` (Left). Vertical movement has Control-key alternatives that suit him: `footer:down` defaults to Down and Ctrl+N, and `footer:up` defaults to Up and Ctrl+P. Navigating up at the top deselects the footer item.

With the right item selected, he presses Enter, which runs `footer:openSelected` and opens it. Escape runs `footer:clearSelection` and clears the selection. Left and Right have no Control-key default, so to avoid arrows completely he would bind other keys to `footer:next` and `footer:previous` in a `Footer` block of `~/.claude/keybindings.json`, opened with `/keybindings`.